n8n's AI Workflow Builder, in the version described in the Claude customer case study on n8n, presented a completed workflow only at the end of generation. The n8n team was exploring whether building node-by-node or subgraph-by-subgraph, the way experienced users actually construct automations, might offer a tighter feedback loop during creation. A more incremental approach could let users shape the workflow as it takes form.